A newsroom tool written in Python generates one-line headlines. It ran on Claude Opus 5 with reasoning switched off, a tight output cap, and a line that grabs the first piece of the reply. On `claude-fable-5-2`, that line no longer finds the headline.

Two assumptions from the old setup need another look, because adaptive thinking is always on for Claude Fable 5.2. The first is position. `thinking` blocks come first in the Messages API response, so `content[0].text` can't be trusted to hold the answer. Select blocks by `type`:

```python
# content is the list of content blocks from the response
headline = "".join(b.text for b in content if b.type == "text")
```

The second is the cap. `max_tokens` covers thinking plus response text, so a value sized for a bare headline now has to hold the reasoning too. Any workload that ran with thinking disabled on Claude Opus 5 should revisit that number.